**Exercise With Solution: Triaging an Inherited List of Model IDs**

*Problem.* An engineer takes over five old services and finds these model IDs in their settings. Which services call an unavailable model, and which have a deadline ahead?

| Service | Platform | Model ID |
|---|---|---|
| A | Claude API | `claude-opus-4-5` |
| B | Claude API | `claude-mythos-preview` |
| C | Amazon Bedrock | Claude Sonnet 4.5 |
| D | Microsoft Foundry | `claude-3-7-sonnet-20250219` |
| E | Claude API | `claude-3-5-sonnet-20241022` |

*Background.* Deprecated models are retiring soon, and retired ones are no longer available. Anthropic's dates cover the Claude API, Claude Platform on AWS, Claude Models on Google Cloud (Anthropic managed) and Microsoft Foundry. Amazon Bedrock and Google-managed Google Cloud keep separate schedules.

*Solution.*

**A has a deadline.** This alias points to Claude Opus 4.5 (`claude-opus-4-5-20251101`), which is deprecated and retires on Jan 22, 2027.

**B has an undated deadline.** Claude Mythos Preview has no alias and is deprecated, with the retirement date not yet announced.

**C is the exception.** Claude Sonnet 4.5 (`claude-sonnet-4-5-20250929`) was retired on Nov 30, 2026 on the four platforms above, yet Bedrock's `bedrock-runtime` still serves it.

**D is unavailable.** Claude Sonnet 3.7 was retired on Feb 19, 2026, together with Claude Haiku 3.5 (`claude-3-5-haiku-20241022`). Switching to Claude Opus 3 (`claude-3-opus-20240229`, retired Jan 5, 2026) or Claude Haiku 3 (`claude-3-haiku-20240307`, retired Apr 20, 2026) would not restore the service.

**E is unavailable.** This Claude Sonnet 3.5 version and `claude-3-5-sonnet-20240620` were retired on Oct 28, 2025. Older IDs went sooner: Claude Sonnet 3 (`claude-3-sonnet-20240229`), `claude-2.1` and `claude-2.0` on Jul 21, 2025.